**Q: New to this. Once the WorkOS connector is added to Claude, what sort of things can I actually ask for?**

You can ask Claude to look up an organization in your WorkOS workspace, audit a user's memberships, or check an SSO (single sign-on) connection. You can also have it inspect a Directory Sync (SCIM) setup or review roles and permissions. Beyond those lookups, the WorkOS connector lets you ask for changes across 300+ operations spanning the WorkOS platform. Requests are written in plain language. Two limits apply to all of them: access is always scoped to what your WorkOS role is allowed to do, and destructive or billing-sensitive actions need your explicit confirmation before they run.